A tutoring app takes the calculator tool away during a quiz and returns it afterward. Having used full definitions to introduce tools mid-session, the developer wonders whether withdrawing one also requires pasting in its definition.

It doesn't. In Claude Platform's Messages API, under the `inline-tools-2026-09-15` beta on models such as `claude-opus-5-6`, a `tool_removal` block still takes a reference. For a calculator declared in `tools`, append this when the quiz begins:

```json
{
  "role": "system",
  "content": [{
    "type": "tool_removal",
    "tool": { "type": "tool_reference", "name": "calculator" }
  }]
}
```

Removal isn't permanent. Later in the conversation, a `tool_addition` block in another `role: "system"` message can re-offer the tool or define it again, so the calculator can come back once the quiz ends.